Billing for `stop_reason: "refusal"` changed on the Claude API on June 2, 2026. This stop reason marks a refused request. From that date, a request that ended with it was no longer charged, provided Claude had not generated any output. The condition is part of the rule: the change covered refusals with no generated output, and it was announced for the Claude API.